# Security review sheet: Enterprise Frontier Safeguards on Claude Platform

These answers describe a Claude Platform workspace configured for Enterprise Frontier Safeguards (EFS), which is in beta.

**Does the vendor keep prompts or responses?**
No. EFS is Zero Data Retention (ZDR) for eligible organizations that use Claude's most capable models, such as Claude Fable 5.2. Anthropic does not retain prompts and responses under it.

**Is anything written down at all, and where?**
Yes. A record called Sealed Safety Data goes to a bucket that the organization owns in its own cloud account.

**What does that record contain?**
It contains prompts, responses and model reasoning, all encrypted in Anthropic's format.

**Can staff with access to the bucket open it?**
They cannot. Sealed Safety Data stays unreadable to the organization's team even though the bucket belongs to the organization.

**Whose encryption key is used?**
EFS accepts the organization's own key or an Anthropic-managed key, and the organization's own key is the recommended one. The default arrangement, Anthropic managed, offers the same two keys, and there the key falls under Enterprise Data Controls.

**Which traffic is in scope?**
Requests to the Messages API in the EFS workspace are in scope, whichever model they call.

**What is out of scope?**
Data that Claude Platform features store for their own use is excluded, and the exclusion holds even when the feature runs within a Messages API request. Code execution containers, Files API uploads, Batch API results and Claude Managed Agents sessions are examples. A reviewer should list any such features that the application uses next to the ZDR answer above.